A university teaching assistant wants to show students a working research chatbot during a lab session. She has the project folder open and asks which commands she has to type, and which of them she must repeat each time.

The Chat SDK × Claude Managed Agents quickstart (`managed-agents/chat-sdk` in anthropics/claude-quickstarts) separates provisioning from serving. Provisioning the agent, the Managed Agents analyst that does the research, is a one-time step:

```
npm run setup
```

Starting the server is the step she repeats whenever she wants the demo running:

```
npm run dev
```

She then opens `http://localhost:3000` in a browser to reach the chat. Since the demo uses the Chat SDK's web adapter, she has no webhook to verify and no tunnel to set up, and Anthropic auth is the only credential.